`ToolUnion` is the wrapper that the memory, tool search and web search tools have in common in the Anthropic C# SDK for the Claude API. Each tool object is passed to the `ToolUnion` constructor. All three tools are non-beta and are used with `client.Messages.*`. For memory, the wrapped class is `MemoryTool20250818`, and the wrapper goes into the `Tools` list of the request.

```csharp
var message = await client.Messages.Create(new MessageCreateParams
{
    Model = "claude-opus-5-6",
    MaxTokens = 1024,
    Tools = [new ToolUnion(new MemoryTool20250818())],
    Messages = [ new UserMessageParam { Content = "Hello, Claude" } ],
});
```